Two developers at an online bicycle shop disagree over a code review. One has added a second Claude request that revises each generated buying guide. The other asks why Claude would follow a rule on the second pass that it missed on the first.

The answer lies in what each request asks for. This design is generate-then-revise chaining: one request produces a draft from the full prompt, and a follow-up request improves that draft. It works because Claude can focus on one specific aspect at a time. Even when the initial response doesn't satisfy all the requirements, the follow-up prompt hands Claude a clear, focused task for improvement.

In the shop's case, the first request covers writing a whole guide under many rules. The second supplies the finished draft and asks only for named fixes, such as removing all emojis.